**Can one update both modernize my agent and drop its advisor?**

*Clever idea, maybe: my Claude Managed Agents agent is on the old `coordinator` type. I'd send the block below and expect the fields to merge.*

```json
{"type": "multiagent_20261001", "advisor": {"type": "disabled"}}
```

They won't merge. A change of multiagent type replaces the entire `multiagent` block, so the agent ends up with only what you sent plus defaults. Its `agents` list is dropped, and `subagents` and `workflows`, which your block doesn't mention, take their defaults, which are on. That block is meant for agents already on `multiagent_20261001`.

To remove just the advisor, resend the `coordinator` block without the advisor entry in `agents`, or send `"multiagent": null` if it was the only entry. Treat moving to the newer type as a separate migration. These APIs are in beta.